**The `TERMINAL` dict in the Cost Optimization claims agent**

`TERMINAL` is a Python dict in the Claude Cookbook's Cost Optimization example that maps the four terminal tools, those that end an agent run, to verdict labels. The agent loop watches for a call to any of them. The system prompt supports this by telling Claude to conclude every adjudication by calling exactly one of `approve_claim`, `deny_claim`, `route_to_supervisor` or `refer_to_siu`.

```python
TERMINAL = {
    "approve_claim": "APPROVE",
    "deny_claim": "DENY",
    "route_to_supervisor": "SUPERVISOR",
    "refer_to_siu": "FRAUD",
}
```